**Our Claude admin "locked" an artifact, and I see a listing lock event in the compliance activity feed. That means people lost access to it, correct?**

No. A listing lock does not change who can open the artifact. The `claude_artifact_listing_lock_updated` activity in the Compliance API feed (`GET /v1/compliance/activities`) records that an organization admin locked an artifact as unlisted, which stops its owner from listing it again. The same activity type also records an admin removing that lock.

The `action` field shows which of the two happened, and its value is `locked`, `unlocked` or `unspecified`. The affected artifact is identified by the tagged ID in `claude_artifact_id`.